**The `upstream` key and dotted setting names**

`upstream` holds proxy settings in a Claude Enterprise MCP tunnel, and all routes share them. It sits under `gateway.config` in chart values, or in `config/mcp-proxy.yaml` on Docker Compose. When adjusting it for an OAuth authorization server, reuse the existing `upstream` key and keep what your other servers need. Read each dot in a name such as `upstream.tls.ca_file` as one level of nesting. For example, `upstream.tls.include_system_cas` set to `true` is written like this:

```yaml
upstream:
  tls:
    include_system_cas: true
```